The chief operating officer of a housing nonprofit has approval to bring in outside help for rolling out Claude. Before he sends inquiries, he wants a list of firms that Anthropic itself has named for this kind of work.

Anthropic gave one on October 26, 2026, alongside the release of the Claude for Nonprofits plugin. It described a growing group of partners that can support nonprofit adoption and named twelve: Accenture, Boston Consulting Group (BCG), The Bridgespan Group, Civis Analytics, Deloitte, fusionSpan, Idealist Consulting, Myridius, SapienAI, Slalom, v4c.ai, and Vera Solutions. Anthropic presented these partners as one answer to a barrier that nonprofits had reported, which was having too few people with AI skills. Since Anthropic called the group growing, the twelve names reflect the list as of that date.